**Q: Once we turn on write access, will Claude check with users before changing things in Microsoft 365? And can they say "always allow"?**

By default, outside Auto mode, Claude asks the user before each call to a write tool of the local Microsoft 365 connector in Claude Desktop. The approval prompt can offer an approval that lasts beyond one call, but not for eleven tools: `outlook_delete_event`, `outlook_respond_to_event`, `outlook_set_vacation`, and the eight send tools. A Code session in bypass permissions mode is an exception: Claude Desktop 20.12914.0 or later calls the other write tools there without asking. Administrators can change any tool's approval state with `toolPolicy` in the connector's entry.